`skills` is an optional array in the configuration of a Claude Managed Agents agent, passed to `agents.create()`. Skills supply the agent with customized "best-practices" context, delivered with progressive disclosure. The array accepts a maximum of 500 skills per agent. An agent can be created without it, since only `name` and `model` are required.